**Q: How many tools does the Adobe CJA plugin for Claude have?**

Twenty-four. The Claude marketplace listing for the Adobe Customer Journey Analytics (CJA) plugin names them with six prefixes: `describe_`, `find_`, `run_`, `search_`, `list_` and `upsert_`. The `find_` group is the largest with eight tools, followed by seven `describe_` tools, four `upsert_` tools and three `list_` tools. The `run_` and `search_` prefixes each have one tool, `run_Report` and `search_Dimension_Items`. Together those groups account for all 24.